**I'm new to agent systems. How is the AES AI auditor organized? Is it one model doing everything?**

It is split into three layers of AI agents, all built with Claude on Google Cloud. AES, a global energy company, developed the system to automate its internal safety audit process. Document processing agents analyze the audit documents and create tasks. Task breakdown agents simplify the complex audit tasks. Report generation agents compile the results and produce the final audit reports. Anthropic's case study describes this as a multi-agent system, meaning separate agents take on separate jobs within the audit.